# Design note: prompts and questions in Claude Code 2.1.286

Claude Code pauses for the user in two kinds of places. Permission prompts ask whether an action may go ahead, and question cards in the VS Code extension's chat panel ask the user to choose among options. Version 2.1.286 (September 30, 2026) revised both.

**One rule for reading claude.ai artifacts.** An artifact on claude.ai can be read through the Artifact tool, or through the WebFetch tool when Claude has its link. The release made WebFetch ask the same questions as the Artifact tool's read:

| Session's network access | Artifact prompt |
|---|---|
| On | None |
| Off | One per artifact |

With network access off, links to two different artifacts therefore produce two prompts. The release also set a boundary on auto mode: a yes from auto mode stopped counting in cases where only the user can answer.

**A visible queue.** Several permission requests can stack up. The release added a count to the permission prompt, such as "2 of 5", which shows the position of the current request in the stack.

**More context before and after a question.** In the VS Code extension, question cards gained option previews. The mockup or snippet for the highlighted choice is displayed beside or under the options. Once the user answers, the conversation shows a Questions row containing every question from the card and the picks that the user made, so the decision stays readable later in the session.